# Worked example: unblocking one device that cannot use the identity broker

An IT team runs Claude Desktop on 3P with Microsoft Foundry and has `inferenceFoundryAuthFlow` set to `broker`, so users sign in to Entra ID through the OS identity broker. One laptop cannot meet the broker's requirements, and its owner is locked out.

**Step 1: change the flow for that device.** The administrator sets `inferenceFoundryAuthFlow` to `browser` on the laptop, which makes sign-in run in the system browser.

**Step 2: the browser shows `AADSTS50011`.** In the browser flow, this code means that the redirect URI is missing from the app registration or does not match. The administrator opens the registration in the Microsoft Entra admin center and finds no suitable entry. The required value is `http://127.0.0.1/callback`, written with the literal `127.0.0.1` and not `localhost`.

**Step 3: the browser confirms, yet sign-in still fails.** The application logs now contain `AADSTS7000218`. The administrator had added the URI under the **Web** platform, which is the cause of this code when it follows the confirmation page. Moving the URI under **Authentication > Mobile and desktop applications**, where it belonged from the start, corrects the registration.

**Step 4: an attempt runs out of time.** The user starts another sign-in and is called away. A browser-flow attempt is limited to ten minutes, compared with five minutes for the device-code and broker flows, and an unfinished attempt fails. The user clicks **Sign in with Microsoft** to begin a new one and completes it within the limit.